HIPAA-ready organizations fall outside the shared acceptance of Anthropic's Platform Zero Data Retention terms. When a company accepts once, in a Claude API organization, for organizations linked in the Verification Portal, a linked organization is covered only if two things hold: it isn't HIPAA-ready, and it's set to **Customer use**. For a linked organization on a cloud platform, ask your Anthropic account team to check the **Customer use** setting.